When an application built on the Zoom Windows Meeting SDK never receives its callbacks, the cause named by the Zoom plugin's Windows documentation is a missing Windows message loop. Without that loop, the callbacks do not fire. The partner-built plugin's skill zoom-meeting-sdk-windows (GitHub repository anthropics/knowledge-work-plugins) treats this as a critical problem, describes it as the hardest one to diagnose, and covers it in `troubleshooting/windows-message-loop.md`.